**Settle a disagreement: search results and HIPAA**

*A teammate insists that anything citation-related on Claude Platform falls outside HIPAA readiness. I remember otherwise for the blocks you use to feed in your own RAG results. Who's right?*

For that feature, you are. Search results, the `search_result` content blocks that give Claude your retrieved text along with a source and title to cite, have a HIPAA status of eligible. The endpoint this covers is `/v1/messages` with a `search_results` source. Keep it apart from the feature's zero data retention status, which is a separate item: search results are eligible for that as well, though with restrictions that apply to Covered Models.